# Code review: a Python script that rolls one bucket out to many workspaces

The script under review attaches a Google Cloud Storage bucket to a list of workspaces for Enterprise Frontier Safeguards (EFS, in beta) customer-owned storage, using the Admin API through the Python SDK.

```python
client = anthropic.Anthropic()

for workspace_id in workspace_ids:
    client.beta.organization.workspaces.update(
        workspace_id,
        inference_data_privacy={
            "safeguards_storage": {
                "type": "external",
                "external_storage_id": "estrg_01SDCCSbTxrXDpWc1phhtcfK",
            },
            "human_review": {"type": "disabled"},
        },
        betas=["efs-2026-10-01"],
    )
```

**Correct as written.** Looping fits the model: an activated bucket is attached individually to each workspace that should use it. The call shape is right too. `safeguards_storage` with type `external` and the bucket's ID sets what the Claude Console labels **Sealed Safety Data storage**, and the bucket's status turns `active`.

**Blocking: the length of the list.** Anthropic limits the number of workspaces and the number of buckets. Past a limit, data doesn't arrive in the bucket and the Console displays no error. Agree on the plan with the Anthropic account team before running this.

**Needs handling: Legacy ZDR workspaces.** Any workspace in `workspace_ids` that is on Legacy Zero Data Retention gets moved to EFS by this update. If a call fails and its `message` says the workspace can't move to your own storage, create a new workspace with the bucket already attached.

**Needs handling: errors.** Log `error.details.error_code`. `storage_not_attachable` points to an unactivated bucket or to an `external_storage_id` that names no External Storage, Anthropic's record of a bucket, in this organization. `storage_profile_mismatch` can appear where a workspace's user profile differs from the bucket's; both must share one or both have none.